Priya runs release tooling for a small team. Their deployment server, connected to Claude Code over MCP (Model Context Protocol), sometimes stops to ask a developer a question in a form. She wants to inspect each answer after the developer submits it and before the server acts on it.

Claude Code's `ElicitationResult` hook event fits. An elicitation is a request for input that an MCP server sends to the user, and a hook is a handler that Claude Code runs automatically at a set point. `ElicitationResult` fires after the user responds, and the hook can observe, modify, or block the response before it goes back to the server.

One case escapes it. When an `Elicitation` hook answers a request for the user, Claude Code sends that answer to the server without running `ElicitationResult` hooks, so Priya's check won't see those answers.